An engineering manager leads a team with mixed experience. One developer began working with Claude only recently, another has built with AI for a long time, and the manager herself mostly makes technical decisions. She wants to know if one Anthropic event could be useful to all three of them.

Code with Claude, the developer event series that Anthropic hosts, names its audience as software developers, engineers, and technical leaders who are building with AI. That description covers both developers and the manager. Anthropic also addresses the gap in experience directly: "Whether you're just getting started with Claude or are an experienced builder, you'll find sessions tailored to your level." The newcomer and the veteran could therefore each look for Code with Claude sessions suited to where they are.